**Q: I'm a front-end developer and curious about the mechanics. When Claude draws a chart in the chat, is it calling some image model and handing me the result?**

The diagrams, charts, and interactive visuals that Claude builds in a conversation are generated using HTML and SVG, two formats you'll know from web work. Claude doesn't generate photos or illustrations the way image-generation tools do.

The choice of HTML and SVG has practical effects. You can interact with the visual, ask follow-up questions about it, and have Claude adjust it as the conversation continues. This feature is in beta on Claude web and desktop, and the Claude Help Center covers it under the name "Custom visuals in chat".